**An admin revoked a permission mid-session, so one tool has to stop working. How do I take it away without costing Claude Fable 5.2 its earlier reasoning?**

Withdraw it by announcement and leave the definition where it is. Preserved thinking on the Claude API checks every replayed `thinking` block against the set of `tools` that produced it, so a tool is never removed from the `tools` array, even when its provider goes away.

Append a `role: "system"` message containing a `tool_removal` block, placed after a user message. This uses the beta `mid-conversation-tool-changes-2026-07-01`. Keep replaying the `tools` array with the old entry unchanged. Your code should still handle a call to the withdrawn tool: if one arrives, return an ordinary "not available" error.